The Zoom plugin's rest-api skill, in Anthropic's knowledge-work-plugins repository, sets a two-point answer pattern for downloading recordings through the Zoom REST API. It advises using webhooks, Zoom's event notifications, to trigger the downloads. It also advises following redirects and keeping the auth headers while doing so. The pattern addresses a common forum ask about `download_url` authentication and redirects.